`files`, `generated_files` and `artifacts`, the arrays on a Claude Compliance API chat message, each have a content endpoint for downloading their entries. The value to pass depends on the array:

- `files`: pass the entry's `id`.
- `generated_files`: pass the entry's `id`.
- `artifacts`: pass the entry's `version_id`, not its `id`.

The arrays come from Get chat messages. These endpoints are available only to Claude Enterprise organizations and require a Compliance Access Key with `read:compliance_user_data`.